Server-side response to a leaked agent identity signing key in self-hosted Claude Managed Agents starts right away:

1. Publish a key set that holds only a new key.
2. Clear your web host's cache.
3. Restart every server with the new key.

The leaked key stays out of `published_key_files`. To verify the switch, check that each server logs the new key's ID as `signing_key_id`.